**Porting a document Q&A bot to an agent setup**

*My bot answers questions over uploaded manuals and shows users the passage behind each claim. I want to rebuild it on Claude Managed Agents. Where do I switch citations on there?*

There is no switch to find, because the citations feature is not available in Claude Managed Agents. Citations, which return the exact document passages supporting each of Claude's claims, are offered through the Messages API on all Claude models. Since your bot depends on those passages, keep its cited answers on the Messages API, where each document block opts in:

```json
{
  "type": "document",
  "source": {
    "type": "text",
    "media_type": "text/plain",
    "data": "The grass is green. The sky is blue."
  },
  "title": "My Document",
  "citations": {"enabled": true}
}
```

The response then holds text blocks with a `citations` list pointing back into the document.